Returning after several months away, Rafael notices that his Model Context Protocol (MCP) group's founding document reads differently than he remembers, and he cannot tell what changed or when.

The charter template in SEP-2149 (MCP Group Governance and Charter Template, a Final process proposal created 2025-01-15) closes with a section for this purpose. Section 9, the Changelog, tracks charter versions with the date and the changes made. Every MCP Working Group and Interest Group maintains a charter following this template, stored at `docs/community/<group-name>/charter.mdx` in the modelcontextprotocol repository.

Rafael suggests that whoever edits the charter also adds a dated Changelog entry. Amendments themselves need a proposal by a Lead, Facilitator or Core Maintainer and approval by Core Maintainers. SEP-2149 records the design as accepted; later changes are not reflected in it.